A studio that makes restaurant point-of-sale software was set up in claude.ai as an organization beneath a parent organization. An engineer who is an Owner up at the parent level offers to check the studio's security review screen, and finds that she cannot see it.

Roles held in the parent don't count here. Whatever gives a member access to the Security posture page, whether **Owner**, **Primary owner**, a custom role with **Owner access**, or a custom role's **Can manage** or **Can view** setting, the member must hold that role in the organization itself. A member whose roles give none of this access cannot see the page.

To let her in, give her a qualifying role in the studio's own organization. For a custom role to work, her role type on the Members page must be **Custom**.